If a Claude Managed Agents session sits idle and each new `user.message` event is rejected with HTTP 400, the session budget is one cause to check. List the session's events and inspect the newest `session.status_idle` event. A `stop_reason` of `budget_reached` confirms that the session paused at its cap. Two actions get it running again, changing the budget or removing it, and nothing else resumes a session that stopped for this reason.